The create request's error handler in hand-written Python for message threads (beta, the Claude Messages API's short-lived conversation storage) absorbs a single code, `thread_unsupported_request`. It sets `threaded = False`, and the turn is resent without `thread`. Any other `anthropic.APIStatusError` is re-raised. This applies equally to the first turn and to a replay, the full resend that replaces a lost thread. `error_code(e)` is your own helper returning `error.details.error_code` from `e.body`.

```python
except anthropic.APIStatusError as e:
    if error_code(e) != "thread_unsupported_request":
        raise
    threaded = False
```